**Lab exercise: find the output token count of a streamed Claude reply**

*Goal.* Locate usage data in a Claude stream with the TypeScript SDK, first on the server and then in a browser.

*Step 1: run a stream and log event types.*

```typescript
const stream = client.messages.stream({
  model: "claude-opus-5-6",
  max_tokens: 64000,
  messages: [{ role: "user", content: "Hello" }],
});

for await (const event of stream) {
  console.log(event.type);
}

const finalMessage = await stream.finalMessage();
console.log(finalMessage.usage.output_tokens);
```

The last two lines do the counting. `finalMessage()` resolves to the complete message, and `usage.output_tokens` on that message is the figure you want.

*Step 2: study the log.* Expect `message_start` exactly once at the top, with the message metadata, and `message_stop` exactly once at the bottom. `content_block_delta` repeats, since it fires for each token or chunk.

*Step 3: answer this.* Which delta event reports usage? It is `message_delta`, which carries message-level updates, namely `stop_reason` and usage. `content_block_delta` carries the next increment of content. Because one such event may be a chunk rather than a single token, read the reported usage instead of counting events.

*Step 4: repeat it in the browser.* Have a server route return `new Response(stream.toReadableStream())`, and read the response `res` on the page:

```typescript
import { MessageStream } from "@anthropic-ai/sdk/lib/MessageStream";

const relayed = MessageStream.fromReadableStream(res.body!);
relayed.on("text", (text) => console.log(text));
const message = await relayed.finalMessage();
```

`MessageStream` converts the relayed body back into an SDK stream object that supports `.on("text")` and `finalMessage()`. This relay forwards every event, thinking and tool calls included, so send only text if users shouldn't see those.